**Letting the SDK choose an MCP App's transport**

When the same MCP App UI has to work in Claude and in other hosts that support MCP Apps, the app's code doesn't have to choose a transport for each one. The MCP Apps SDK can detect the host and select the transport on its own. You get this behavior by leaving out the transport argument when the app calls `App.connect()`. The server-side counterparts for multi-host support are `registerAppTool()` and `registerAppResource()`.